**Design note: a reasoning panel for a streaming Claude chat interface**

This note covers an interface that shows a reasoning panel above the answer, driven by Messages API stream events from Claude Opus 5.6 or Claude Sonnet 5.6.

**Request.** Send `thinking={"type": "adaptive", "display": "summarized"}` (Anthropic Python SDK syntax), for example with `model="claude-opus-5-6"` and `max_tokens=20000`. This enables adaptive thinking and requests a summary of Claude's reasoning for the panel.

**The panel is optional.** Under adaptive thinking the choice to think belongs to Claude, so some responses include no thinking block. Create the panel only when such a block opens. When one exists, it precedes the text block, which suits a layout with the panel on top.

**Block lifecycle.** A thinking block begins with empty `thinking` and `signature` fields:

```sse
event: content_block_start
data: {"type": "content_block_start", "index": 0, "content_block": {"type": "thinking", "thinking": "", "signature": ""}}
```

Next come `thinking_delta` events, whose text goes into the panel. A `signature_delta` event then carries the signature, which the API uses to verify the block's integrity:

```sse
event: content_block_delta
data: {"type": "content_block_delta", "index": 0, "delta": {"type": "signature_delta", "signature": "EqQBCgIYAhIM1gbcDa9GJwZA2b3hGgxBdjrkzLoky3dl1pkiMOYds..."}}
```

Finally, `content_block_stop` closes the block.

**Waiting state.** On Claude Opus 5.6 and Claude Sonnet 5.6, summary text does not appear until the reasoning is finished, so a pause is expected. Any `thinking_delta` events received in that interval are empty. Keep a loading indicator in the panel until the first non-empty `thinking` string arrives, instead of clearing it on the first delta.